A coding agent rebuilds each assistant turn from streamed events so that it can send the history back after running tools. The developer kept only the readable text of the thinking and discarded any delta type that the handler didn't recognize.

One discarded type must be kept. In a Claude Messages API stream, the last delta of a `thinking` block is a `signature_delta`, and its `signature` has to stay with that block. This holds for both values of the thinking `display` setting: `"summarized"`, where `thinking_delta` events carry a summary, and `"omitted"`, where their `thinking` strings are all empty.

The agent's handler should therefore store the `signature` with its block, even when no thinking text was received. During tool use, `thinking` and `tool_use` blocks must go back to the API as they came.